**Extended thinking budgets on Claude Opus 4.6 and older: one inequality to check**

Extended thinking on Claude Opus 4.6 and earlier models is sized with `budget_tokens`, the thinking budget, and the Claude API validates it against `max_tokens`, the output limit of the same request. The rule is strict: `budget_tokens` < `max_tokens`. Equal values don't satisfy it.

```
# Error
thinking: budget_tokens=10000, max_tokens=1000

# Valid
thinking: budget_tokens=10000, max_tokens=16000
```

Only the output limit differs between the two lines. The budget of 10000 is acceptable as soon as `max_tokens` exceeds it.